A request that uploads a new Plugin version in a Claude Enterprise organization needs no beta header, provided it carries `anthropic-version`. Leaving out both headers is not allowed. Clients may still include the Plugins beta header, since the Claude Plugins API accepts it on Create Plugin Version (`POST /v1/organizations/plugins/{plugin_id}/versions`):

```bash
-H 'anthropic-beta: ce-plugins-2026-09-01'
```

Claude Platform (Claude Console) organizations and those with HIPAA readiness enabled cannot call this API.